**I'm new to the Claude API. Is there a knob on Claude Opus 4.8 for making it cheaper and faster when I don't need full power?**

Yes, it's called the effort parameter. It sets the balance between Claude's intelligence and the tokens it spends, so you can give up some capability in exchange for faster speed and lower cost. Claude Opus 4.8 has five effort levels, from highest to lowest:

- `max`
- `xhigh`
- `high`
- `medium`
- `low`

Effort is likely to be more important for Claude Opus 4.8 than for any earlier Opus model. If you're upgrading to it, experiment actively with different levels to tune token usage and intelligence for your workload.